**Reading the budget formula for an eval hill-climb, one symbol at a time**

An eval hill-climb improves a Claude-powered app by repetition: run a fixed set of test cases, read the failures, make one change, run again. When someone sets a budget or asks what the loop will cost, the total is written as:

```
(N + 1) × R × $X
```

**N + 1.** N is the number of planned rounds, and the extra 1 is the baseline run of the unchanged app. Five rounds therefore mean six runs.

**R.** A rep is one repetition of the whole case set. R counts the reps in each run.

**$X.** This is the price of a single pass at one rep, and it is built from records. Take a recent results file and total the `usage` fields of every case. With no such file, run a small sample to get them. If a judge model grades the outputs, its calls belong in the total. Multiplying those tokens by per-token prices yields $X.

With illustrative values N = 5, R = 2 and $X = $12, the figure is 6 × 2 × $12 = $144.

Summing usage and applying prices are the first two of four estimation steps. The third is duration: time a real run from start to finish and scale that measurement instead of estimating it. The fourth is a rough allowance for the analysis turns in each round, which is typically small next to the eval itself.

The approved figure is tied to its inputs. The loop must run the N, R and case count that were presented, and if more reps or the data split would later carry the total past the approved ceiling, that is raised before work continues.